Going through the Claude API directly is one route to cloud sandboxes for Claude agents, and two more routes exist. Developers who want each Claude Managed Agents session to run in its own fresh container from a cloud environment can use the feature, in beta, on either of two other platforms. One is named Claude Models on Google Cloud (Anthropic managed), and the other is named Claude Platform on AWS.